The sector seed reference of the S&P Global funding-digest skill marks three AI companies as excluded from its seeds, the starter names for a sector search. It says Inflection AI's core team was absorbed by Microsoft in March 2024 and that Adept AI was largely absorbed by Amazon in 2024; both have historical rounds but no new activity. DeepMind is left out because it is a subsidiary of Alphabet and has no independent funding rounds.